Claude was described as "more relatable and creative" by Eric Davis, Head of AI Tech Collaboration Group at SK Telecom, in Anthropic's case study on the company. According to that case study, the other AI models produced formal, detached responses, while Claude demonstrated the cultural sensitivity needed for natural conversations across Korean regional dialects. Natural communication was the second of three requirements behind SK Telecom's choice.